**Q: Orion plugin for Claude: what does it do?**

A: Orion says that its plugin for Claude for Financial Advisors, Anthropic's offering for advisory teams, brings a firm's portfolio and CRM (customer relationship management) data into three kinds of work: meeting prep, follow-up drafts and pipeline review. All of this happens within the firm's existing permissions and controls, according to Orion. The company adds that the technology handles more of the preparation in the background so that the advisor can stay focused on the client and the conversation. In Orion's words, "Advisors walk in prepared, without spending hours pulling everything together."